Your app gets `access_denied` when someone comes back to it after seeing a message that the app is in testing. For a Sign in with Claude app (beta) that's still in testing, this is what happens to anyone you haven't listed. To let the person in, enter their Claude account email address on the app's **Settings** tab in the Claude Console, click **Add**, and then click **Save changes**. The list there, **Test users**, holds up to 10 people.